Role names aren't the problem for a hotel concierge bot's team: theirs start with `anthropic-efs-<RoleDigest>-` rather than being fixed like `anthropic-efs-ingest`. Yet the Claude Console rejects their bucket under **Safety Case and Transcript storage**.

For Amazon S3 customer-owned storage in Enterprise Frontier Safeguards (beta), a bucket without fixed role names usually needs a repair. Correct whatever the failed checks list, then save the workspace again. Three outcomes go to your Anthropic account team instead:

* The sole failed check starts with "Another organization's External Storage".
* The message says the bucket can't store Cases and transcripts.
* The message says storage can't be attached for transcripts yet.

The team's message says storage can't be attached for transcripts yet, so they contact their account team rather than editing anything in AWS.